**Avoiding Git LFS downloads from a plugin marketplace**

A Claude Code plugin marketplace hosted in a Git repository may include files tracked with Git LFS, Git's Large File Storage extension. Starting with Claude Code 2.1.153 (May 28, 2026), those LFS downloads could be left out of the clone and update steps. The setting for this was an option on marketplace sources of type `github` or `git`, named `skipLfs`.